Several teams at an animation studio each keep a slightly different copy of the same asset-renaming agent's settings. Nobody can tell which revision ran last week, and the description of the sandbox it works in is copied around just as loosely.

Claude Managed Agents separates those two things into two APIs, both in beta. With the Agents API, the studio defines an agent configuration that is reusable and versioned, so teams share one definition. With the Environments API, it configures sandbox templates for agent sessions.

```
POST /v1/agents          GET /v1/agents
POST /v1/environments    GET /v1/environments
```

What the agent is goes under `/v1/agents`, and the template for the sandbox goes under `/v1/environments`. Running the agent is the job of a third beta API, the Sessions API (`POST /v1/sessions`), which runs stateful agent sessions in managed cloud sandboxes.